**Finding cache statistics in streamed and non-streamed responses**

A dashboard that tracks prompt caching on the Claude API needs to know, for each call, how many tokens were stored, how many were reused and how many bypassed the cache. For a streamed call, those counts arrive in the `message_start` event. For an ordinary call, they sit within `usage` in the response. In the same order, the fields to record are `cache_creation_input_tokens`, `cache_read_input_tokens` and `input_tokens`.